**Our team spreadsheet mixes current staff with people starting next month. How do I get both kinds into the same Claude Enterprise group?**

Split the list by whether each person has joined, since the Admin API has a route for each.

Someone who is already a member of one of your enterprise's organizations goes in by `user_id` through `POST /v1/organizations/rbac_groups/{rbac_group_id}/members`. For someone who hasn't joined, list the group in `rbac_group_ids` when creating the invite, and it's assigned when they accept. In Anthropic's Python SDK:

```python
client = anthropic.Anthropic()

invite = client.organization.invites.create(
    email="newhire@example.com",
    role="user",
    rbac_group_ids=["rbac_group_01UvWxYzAbCdEfGhIjKlMn"],
)
```

Invites need `write:members`, and a non-empty `rbac_group_ids` additionally needs `write:rbac_groups`. Organizations whose identity provider provisions users automatically (JIT or SCIM) can't create invites through the API.